# `python -m pytest` in computer-use-best-practices

`python -m pytest` is the command that runs the test suite of computer-use-best-practices, a project in the anthropics/claude-quickstarts GitHub repository. The project is a macOS-only reference implementation of computer use and browser use with Claude. It is meant to be read, understood and modified rather than imported as a library or treated as a production-ready SDK.

```bash
python -m pytest
```